**Q: Since mid-November our people hit the token cap in Claude Desktop much earlier, especially those on Auto mode. We didn't lower it. What changed?**

More usage is counted against the same cap. For third-party deployments, Claude Desktop v6.6395.0 (2026-11-17) changed the token limit set with `inferenceMaxTokensPerWindow` so that it also counts Auto mode's built-in safety check and requests that were stopped. The figures shown in Settings > Usage changed in the same way and include both.

As a result, people reach the limit sooner, most of all in Auto mode, which matches what you're seeing.